Anthropic-managed cloud environments host the work of a Claude Tag conversation begun in Slack, and also of a Cowork conversation begun through the web or mobile version of claude.ai. A self-hosted runner pool is an alternative place for Claude Tag sessions to run. In all of these cases the Compliance API, whose session endpoints serve only Claude Enterprise organizations and cover some products in beta, classifies the conversation as a remote session and returns it through the remote session endpoints.